**A thinking budget rejected by Claude Haiku 5.5**

A Claude API request written for an older model with `thinking: {type: "enabled", budget_tokens: N}` gets a 400 when it is sent to Claude Haiku 5.5. The cause is `budget_tokens`, since this model takes no thinking budget. Dropping the budget does not lose thinking, because Haiku 5.5 has it on by default in its only supported mode, adaptive thinking.